**Drawing the speed indicator before anyone types**

Camille designs an editor extension with a small indicator for fast mode. Today it stays blank until the first answer completes, because her code reads the state only from the final result message. She thought about sending a throwaway prompt at launch just to fill it in.

The TypeScript Agent SDK makes that workaround unnecessary. The two fast mode fields, `fast_mode_state` (`"on"`, `"off"` or `"cooldown"`) and `fast_mode_disabled_reason` (the code naming the check that blocked fast mode, Claude Code v2.1.219 or later), aren't limited to `SDKResultMessage`. The same pair appears on `SDKSystemMessage` and on `SDKControlInitializeResponse`, which lets an app read the fast mode state before the first turn.

Camille can set the indicator from either of those two, then refresh it from each later `SDKResultMessage`. If the reason reads `pending`, the availability check simply hasn't completed yet.